**Q: An environment update in our compliance feed has a `products` entry with an empty `current_products` list. Does that mean nothing can start sessions there now?**

A: It means the opposite: `current_products` is empty when every product may start new sessions in the environment. In the Claude Compliance API (`GET /v1/compliance/activities`), the `products` entry of an `environment_updated` activity records that the products allowed to start new sessions were set. When the optional `current_products` array has values, they are product names such as `claude_tag`:

```json
{"type": "products", "current_products": ["claude_tag"]}
```

Two cautions apply. The entry can also appear when the products may have been set, because the outcome of a failed change is not known. The earlier list is not recorded, so this entry gives no before-and-after comparison.